**Briefing: The Web Reference Map for Zoom Virtual Agent in the Zoom Plugin**

Anthropic's `knowledge-work-plugins` repository on GitHub includes a partner-built Zoom plugin for Claude, meant for planning, building and debugging Zoom integrations. Its virtual-agent skill carries a short file called the Web Reference Map, located at `partner-built/zoom-plugin/skills/virtual-agent/web/references/web-reference-map.md`. The file has two parts: a list of core documentation links and a set of operational notes.

Four pages of Zoom's developer documentation make up the core list, all under the same `/docs/virtual-agent/web/` path:

| Topic | URL |
|---|---|
| Get started | https://developers.zoom.us/docs/virtual-agent/web/get-started/ |
| Chat embed | https://developers.zoom.us/docs/virtual-agent/web/chat/ |
| Campaign controls | https://developers.zoom.us/docs/virtual-agent/web/campaigns/ |
| SDK reference | https://developers.zoom.us/docs/virtual-agent/web/reference/ |

The operational notes first weigh two modes for a web integration of Zoom Virtual Agent. Campaign mode, in the plugin's words, "supports central admin routing and lower app-code churn," where churn refers to how much the application's own code has to change. Entry ID mode comes with a caution: it "can increase friction and should be selective." The map does not forbid Entry ID mode, but it advises using it only in chosen cases.

A final note concerns preflight checks. The plugin names three items to keep in them: the script host, the CSP (Content Security Policy), and environment alignment, which it writes as `us01`/`eu01`.